**Q: I'm writing my first MCP server over HTTP. When a header disagrees with the body, what should the response I send back actually look like?**

SEP-2243, the MCP proposal created 2026-02-04 for the Streamable HTTP transport, has the server answer with HTTP `400 Bad Request` and a JSON-RPC error response like this one:

```json
{
  "jsonrpc": "2.0",
  "id": 1,
  "error": {
    "code": -32001,
    "message": "Header mismatch: Mcp-Name header value 'foo' does not match body value 'bar'"
  }
}
```

The code `-32001` is named `HeaderMismatch`. In this example, the `Mcp-Name` header, which mirrors `params.name` or `params.uri` from the body, said `foo` while the body said `bar`. The message names the header and both values. SEP-2243 is Final and kept as a historical record, so the current MCP specification has the authoritative requirements.